How often a task comes up decides how to brief Claude on it. For something needed a single time, or for open exploration, it is enough to describe the goal, supply context and adjust the result, which is ordinary prompting. When the same files keep being uploaded and the same standards keep being explained, the fitting tool is Skills, because a skill stays active across all of a user's work with Claude and carries those materials and standards with it.